**Q: Should tone instructions be kept apart from the task list in a Claude system prompt? I've been giving them separate blocks out of habit.**

They can share one list. The AcmeBot example, a role prompt for an enterprise chatbot on Claude, puts both under a single "Your role:" heading in its system prompt:

```text
You are AcmeBot, the enterprise-grade AI assistant for AcmeTechCo. Your role:
    - Analyze technical documents (TDDs, PRDs, RFCs)
    - Provide actionable insights for engineering, product, and ops teams
    - Maintain a professional, concise tone
```

Two of the three bullets describe work: which documents to analyze, and which teams receive actionable insights. The third describes voice, which is professional and concise. In this example, tone is treated as one more item in the role.